A newly promoted head of security at a regional logistics firm has spent a month closing the obvious gaps. Her board now wants to know what deserves next year's budget.

Anthropic has published guidance for this stage. On December 18, 2026, it released "Seven security projects for defenders to start now" by Michael Moore, Anthropic's Cybersecurity Lead. The article describes seven longer-term projects that security teams should start now to keep hardening against AI-enabled attacks.

It follows the first post in Anthropic's series "Giving defenders the advantage." That post covered six steps defenders can take right away to find and close security gaps, most of them within a team's reach in days or weeks. Moore's article turns to work that needs more investment. She can treat the six steps as her short-term list and the seven projects as her plan for the budget, since each project comes with a first step to take now.